**Briefing: Claude Code's `telemetry` mod for a code reviewer**

**Purpose.** The `telemetry` mod is a plugin that ships inside Claude Code. It implements the `telemetry.log` and `telemetry.mark` events, through which a plugin records an event as a first-party analytics row or marks one use of a feature.

**Placement.** Claude Code's CLI seats the mod on each build whose own analytics are on, and it runs nowhere else.

**Callers served.** Plugins bundled with the CLI and official plugins are served. Rows and marks from every other caller are refused.

**Answers given.** Once a call is past the mod's gate, the hook on `telemetry.log` or `telemetry.mark` checks the entry. A valid entry has its row queued, and the hook answers `{ value }`. A rule-breaking entry draws `{ deny }` together with the reason, which is the reason the caller sees named when its promise rejects.

**Session information read.** On `$`, the interface the engine passes to hooks, the mod calls `session.authorize`, `session.id`, `session.model`, `session.surfaces`, `session.cwd`, `session.repo` and `session.version`. It also calls `session.identity`, taking only its `kind`, and `session.machine`, which covers the system, kernel and hardware as well as which package managers and runtimes are on the PATH.

**Session events hooked.** At `session.start` the mod learns whether a person is at the prompt. At `session.end` it sends what still waits.